**Deciding yourself when an agent gains a new MCP tool**

All tools exposed by a Model Context Protocol (MCP) server are enabled by default in Claude Managed Agents (beta). If you want to review the operator's additions first, or the agent needs only three tools from a long catalog, reverse the default and name what you want:

```json
{
  "type": "mcp_toolset",
  "mcp_server_name": "github",
  "default_config": { "enabled": false },
  "configs": [
    { "name": "list_issues", "enabled": true },
    { "name": "get_issue", "enabled": true },
    { "name": "add_issue_comment", "enabled": true }
  ]
}
```

Anything unlisted stays off. The setting responsible is `default_config.enabled`, paired with `enabled: true` entries in `configs`.